**New to this. Our agent will run scripts that outside contributors submit, alongside our own internal jobs, on self-hosted Claude Managed Agents sandboxes. How should I split things up?**

Split by trust boundary, the line between workloads that shouldn't trust each other. When self-hosted sandboxes run untrusted code, use one workspace plus one environment per trust boundary. In your case, contributor scripts get their own workspace and environment, and internal jobs get another pair. A second environment inside the same workspace covers only half of that rule.

Creating each environment in Python looks like this:

```python
client = anthropic.Anthropic()

environment = client.beta.environments.create(
    name="self-hosted", config={"type": "self_hosted"}
)
```

Each environment has its own `ANTHROPIC_ENVIRONMENT_KEY`, scoped to its work queue. Anthropic cannot sandbox tool execution inside your container, so isolation there is yours to build.